Block entries are the Claude Tag domain entries that refuse requests to a host Claude could otherwise reach. With default settings, one matches every port, method, and path. Two cautions apply. A block entry doesn't stop every way of reaching a host, such as opening a page with Claude's fetch tool. Blocking only part of a host is also less dependable and can break some tools. Entries live in a Bundle and are managed with the beta Claude Tag API, for Claude Enterprise organizations only.